**One `slab/` object has outlived its neighbors by a long way. Will Anthropic get to it eventually?** *Claude Platform, customer-owned Amazon S3 bucket.*

Not necessarily. With Enterprise Frontier Safeguards (EFS, in beta) on Claude Platform, Anthropic deletes an object under `slab/` only after everything inside it is past its retention period. Anthropic also looks through each day's `slab/` objects for only a limited number of days. An object that hasn't been deleted by the end of that window stays in the bucket, because no lifecycle rule in the setup files removes it. Leave such an object alone while a workspace uses the bucket. If you can't keep it, contact your Anthropic account team, unless you're deleting the storage destination.